A PDF, a text file, or an office document that Claude generates with the code execution tool on the Claude API downloads without a signature, because signing doesn't support those formats. Your own uploads are stored exactly as sent, along with any credential already in them. Generated media is treated differently: images such as PNG, JPEG, GIF, WebP, TIFF, HEIC, AVIF, and SVG, video such as MP4 and MOV, and audio such as MP3, WAV, FLAC, and M4A. Downloaded through the Files API, these carry a signed metadata manifest called C2PA Content Credentials.